**When a custom tool shows no permission policy**

`always_allow` is what a missing permission policy means for a custom tool on a Claude Managed Agents agent read through the Anthropic Terraform provider. If nobody set a policy for the tool, the provider's `anthropic_beta_agent` data source can leave the attribute out, so anyone inspecting the result should allow for its absence. The read-only attribute in question has this path:

```
tools.custom.permission_policy
```

The provider is public beta software, and Anthropic warns that breaking changes may require configuration updates.